# Troubleshooting: Claude Tag Doesn't Respond in Slack

Claude Tag is Claude working in your Slack workspace. To test it in a channel Claude has been added to, send:

```text
@Claude what can you access from this channel?
```

Getting an answer confirms that Claude is running in the channel, and the answer describes what it can reach. When something else happens, match the symptom below.

**Typing `@Claude` doesn't show Claude with an APP badge in the suggestion list.**
Cause: the Claude app isn't installed in the workspace.
Fix: ask your Slack admin to install the Claude app.

**The mention sends, but Claude doesn't reply.**
Cause: setup isn't finished for this channel.
Fix: ask your Claude organization admin to enable Claude Tag for the channel, and give them the channel name.

**Slack says "You don't have permission to invite people to this channel".**
Cause: you tried to add Claude where the channel or workspace limits who can add people.
Fix: go to **Channel details** → **Agents & apps**, select **Add**, and choose **Claude**. In some Slack versions that area is called **Integrations**. Otherwise, have someone who can add people to the channel add Claude.

**Claude replies "I couldn't find a Claude Code environment for your account".**
Cause: Claude couldn't resolve an environment for the DM. One-to-one DMs run on your account rather than the organization's.
Fix: begin by mentioning Claude again.

The first two symptoms go to different people: a missing app is a job for the Slack admin, while a silent channel is a job for the Claude organization admin.